**Our repo's `.claude/` settings define a default permission mode, so every new desktop session must start in it, right? Mine didn't.**

Not necessarily. In Claude Desktop's Code tab, `permissions.defaultMode` in a settings file sets the default permission mode, which controls when Claude asks before acting, for new local sessions. But a mode you select in a local session is remembered for that folder, and it beats a `defaultMode` in the project's `.claude/` settings. Plan is the exception: choosing it affects only the current session.

There's another possible cause. A new local session may still open in a `defaultMode` that comes from `~/.claude/settings.json` or from managed settings. Because of that, check which mode is active before sending your first message.